The `prompt.submit` hook of Claude Code's diff mod, the `/diff` pane plugin, acts on the armed file, which is the one chosen with a file's ask button. It checks that file again, adds its hunks to the prompt's context and disarms it. A task's notice, a scheduled prompt or a peer's message leaves the file armed. The mod's `turn.complete` hook runs at the end of a main-loop turn with the pane seen, and has the next poll ask a non-git system's `revision` anew.